An office administrator at a design studio had two chores she kept postponing: writing up what was said whenever the team talked things through together, and setting up a repeatable process for routine requests. Slack's productivity-boosting tools cover both. In Anthropic's customer case study on Slack, these tools appear among the Slack AI features enhanced by Claude models. Slack's AI acts as an intelligent assistant that helps users build workflows and create detailed meeting notes from huddles. The case study says this provides real-time advantages within the platform. If the studio holds its conversations as Slack huddles, the administrator can have Slack's AI help produce the notes, and she can use the same assistant for help building the workflow.